**Vaults, memory and files compared: how each one reports a refusal**

Three groups of Claude API requests word their failures differently when they come from a `limited` cloud sandbox (restricted network access) in Claude Managed Agents, a beta feature using the header `managed-agents-2026-04-01`.

| Group | Situation | Status | Message opening |
| --- | --- | --- | --- |
| Vault or vault credential | Key belongs to another organization | 403 | `The organization that sent this request is not allowed from this sandbox.` |
| Vault or vault credential | Create or update | 403 | `Requests sent from a sandbox with restricted network access are not allowed to use this endpoint.` |
| Vault credential | Content set in `auth` | 403 | `Requests sent from a sandbox with restricted network access are not allowed to set` |
| Memory store, memory, memory version | Key belongs to another organization | 403 | `This credential's organization is not allowed from this sandbox or network.` |
| Memory store, memory, memory version | Any other changing request | 403 | `Requests sent from a sandbox with restricted network access are not allowed to create, change or delete memory stores or memories.` |
| File upload or download | Not stated in the message | 404 | No cause given |

The `auth` field in the third row is spelled `Auth` in C# and Go.

Vault and memory errors say in their text when the key's organization is the problem. File errors do not, so a 404 on an upload or download is easy to mistake for an absent file. The check has to be done by hand: identify the organization that owns the key, and if it is another organization, move the file call out of the sandbox. For the five 403 rows, the fix is to move the request out of the sandbox.